The status screen in a theater's box-office tool shows Claude API failures wrapped in stray quotation marks. Its script already picks a single string out of the error, and it already passes the flag for unquoted output, yet the marks remain on one older machine.

The version of the Anthropic CLI (`ant`) is the thing to check. `--transform-error` applies a GJSON path, an expression that selects part of a JSON document, to an error response. `-r` (`--raw-output`) prints a string result without quotes, and from `ant` 2.7.0 it also unquotes a string picked with `--transform-error`.

```sh
ant beta:agents retrieve --agent-id agent_01... \
  --transform-error '<GJSON path>' -r
```

On Linux, WSL and macOS, running the installer again upgrades the CLI:

```sh
curl -fsSL https://platform.claude.com/install/ant.sh | sh
```